Two questions typed into a chat prompt are a small price when the alternative is a faulty foundation under every lesson that follows. That trade-off applies to the command-line Model Context Protocol (MCP) chatbot in the course "Building with the Claude API", where later lessons all build on the initial setup, so an unnoticed fault there affects each of them. The habit Claude Academy draws from this case is to scale the care put into verification to how much a mistake would cost.